# Worked example: reading one night's ZDR status report

Every night, a Go job at a platform on Claude Platform reads `Programs.Efs.Status` for each end customer marked for zero data retention (ZDR). C# uses the same path, and other languages use `programs.efs.status`. The field name refers to Enterprise Frontier Safeguards (EFS) because ZDR and EFS share one mark, although ZDR has its own terms and workspace.

The job exists because Anthropic can decline or withdraw ZDR for a marked customer while the ZDR workspace might go on serving them with no error. Tonight it flags three customers.

**Customer A: `rejected`.** Three actions follow. The platform stops ZDR, removes the mark, and serves A as a customer without EFS.

**Customer B: `active`, with `data_retention_exemption` showing `inactive` for the past hour.** That is longer than a few minutes, so ZDR stops. The mark remains in place, since removing it would end B's EFS approval.

**Customer C: `pending`, but `active` yesterday.** A return to `pending` after `active` means stopping ZDR. Catching this case depends on knowing the earlier value, so the job stores each result.

A fourth customer, D, isn't flagged. Anthropic told the platform that afternoon to stop ZDR for D. The status doesn't show every refusal, so the platform acts on the instruction.

For all four, stopping ZDR is the same operation: their requests for models under the platform's ZDR terms move to 30-day retention.

| Customer | ZDR | Mark removal called for |
| --- | --- | --- |
| A | Stopped | Yes |
| B | Stopped | No, keep it |
| C | Stopped | Not specified for this status |